**Can custom tools in Claude Managed Agents use the auto permission policy yet?**

Yes, in beta. Anthropic announced in the Claude changelog on December 9, 2026 that custom tools on Claude Managed Agents can take any permission policy, and auto is one of them. A custom tool is one that your own application runs, and its permission policy governs whether a call to it is permitted. With auto, the server checks each call and either allows it, denies it, or asks you. The changelog entry is titled "Auto mode for custom tools" and lists the account type as API.